**What should the entry command of a custom sandbox image be? We have one plain image and one that runs `kubernetes/sandbox/worker.sh`, both for a self-hosted Claude Managed Agents server.**

The plain image puts both wrapper scripts ahead of the worker's command:

```bash
cma-with-egress cma-with-repositories ant beta:worker run ...
```

`cma-with-egress` points the session's tools at the egress gateway if the server runs one, and `cma-with-repositories` clones the session's repositories.

The image that runs the archive's `kubernetes/sandbox/worker.sh` skips the prefix, because that script starts the worker in this form already. It skips only that step, though. Both images need `image-build/with-egress.sh` copied to `/usr/local/bin/cma-with-egress` and `image-build/with-repositories.sh` copied to `/usr/local/bin/cma-with-repositories`, with both files executable.